**Where `login_notice` text appears**

`login_notice`, the sign-in message configured in the Claude apps gateway's `gateway.yaml`, is shown in two places under the heading `Notice from <gateway hostname>`. One is the gateway's verification page in the browser, and the other is the interactive sign-in screen in the terminal. Every gateway replica must run Claude Code v2.1.319 or later. For the terminal screen, the developer's own machine needs that version or later as well.